**Quick one: which lifecycle numbers are hard-coded in the EFS bucket Terraform?**

For a customer-held S3 bucket with Enterprise Frontier Safeguards (EFS) on Claude Platform, these settings have no variable behind them:

| What | Where | Setting |
|---|---|---|
| Noncurrent versions expire | `slab/`, `media/`, `inventory/`, and the same folders under `safeguards-data/` | 3 days |
| Current inventory reports expire | `inventory/`, `safeguards-data/inventory/` | 14 days |
| Incomplete multipart uploads abort | Whole bucket | 7 days after initiation |
| Expired delete markers | Whole bucket | `expired_object_delete_marker = true` |

The last row is the rule `anthropic-expire-delete-markers`. Keep all of these as written, because a bucket that lacks a required rule or adds an expiry rule fails "Test setup" in the Claude Console or a later check.